To learn which user profile a piece of External Storage is bound to, read `user_profile_id`, whose value is that profile or null. Its human-friendly name is in `display_name`, which is null when no name was set. Six more read-only attributes sit beside these two: `created_at`, `updated_at`, `id`, `provider_config`, `setup_template_version` and `status`. All eight belong to the Anthropic Terraform provider's `anthropic_beta_external_storage` data source.